Hannah runs a server for a property management company, and every request to it requires signing in. She assumes that because callers must authenticate, any reply stays with the person who asked, so she labels all replies as shareable to cut load.

That assumption is wrong under the Model Context Protocol (MCP) specification, version 2026-07-28. The `cacheScope` field controls who may cache a response. A value of `"public"` indicates that the response contains no user-specific data and can be safely shared. Servers MUST be aware that such responses may be shared between callers even when the result comes from an authenticated endpoint: any client, shared gateway or caching proxy MAY store and serve them to any user. Hannah keeps `"public"` for lists that are identical for all users and switches `resources/read` results that depend on the authenticated user to `"private"`.